# The shape of a List User Activity row

List User Activity is the Claude Enterprise analytics endpoint that reports what each member of an organization did across Claude products. It is called as `GET /v1/organizations/analytics/users`, is available to organizations on a Claude Enterprise plan, and requires an API key with the `read:analytics` scope. The `anthropic-version` header is accepted and optional.

The response carries `data`, an array of `AnalyticsUserActivity` objects. Each object includes the product groups `chat_metrics`, `claude_code_metrics` and `cowork_metrics`, along with three standalone counters: `claude_apps_tagged_request_count`, `connector_file_download_count` and `connector_file_upload_count`.

**Chat.** The `chat_metrics` object, of type `AnalyticsChatMetrics`, describes one user's claude.ai activity on a given day. Its `message_count` is the number of messages sent, and `thinking_message_count` is the number of messages that used extended thinking. The field `shared_conversations_viewed_count` records how many times the user opened a shared conversation in a project, while `connectors_used_count` counts MCP connector invocations.

**Claude Code.** Coding output is reported under `claude_code_metrics.core_metrics`. That object holds `commit_count` for commits made, `pull_request_count` for pull requests created, `lines_of_code.added_count` and `lines_of_code.removed_count` for lines changed, `distinct_session_count` for sessions, and `artifacts_created_count`.

**Cowork.** Under `cowork_metrics`, `action_count` is the number of tool actions completed in Cowork sessions, and `connectors_used_count` is the total of connector invocations in those sessions. The field `dispatch_turn_count` counts completed turns of Dispatch, the background agent. A fourth field, `distinct_connectors_used_count`, counts how many different connectors were used. It is approximate, with typical error under 2%, when the request covers a date range, and it is null on aggregated rows where a distinct count cannot be computed.